`kms:GenerateDataKey` is the permission that a new KMS key's policy must grant to Amazon S3 when you switch the key of a customer-owned storage bucket for Enterprise Frontier Safeguards (EFS, a beta on Claude Platform). With it, S3 Inventory can deliver its daily reports. The key policy in your setup file already contains this grant and shows what to reproduce. The step belongs to the key change procedure for IAM roles created with your own tooling.